An owner with no tool connected in some category, a ledger for instance, should hear two things from Anthropic's small-business plugin: the name of the category and the fallback. A vendor to go and buy is not among them. This behaviour is what the connector neutrality rule adds to the plugin's router, the component that matches plain-English requests to skills. The router's preference for connected tools was already covered by its Step 5 rules.